**A config-fixing agent with an undo handler**

An operations engineer maintains an agent that patches server configuration files and runs small scripts to check the results. It was built on Claude Sonnet 4, and its handler has a branch that reverses Claude's last file change. She is moving it to Claude Sonnet 5.6.

The file changes go through the text editor tool, and Claude Sonnet 5.6 accepts just one version of it: `text_editor_20250728`. A migration from Claude Sonnet 4 involves these updates:

- Switch the text editor tool to version `text_editor_20250728`.
- Set the tool's name to `str_replace_based_edit_tool`.
- Delete the code that handles the `undo_edit` command.
- Because this agent runs its scripts with code execution, upgrade that tool to `code_execution_20260521`.

An application that doesn't use code execution skips the last item.